Disable or delete? The developer retiring a prototype chess-lesson generator hovers over both options for its Google Cloud KMS key. The company might revive the prototype next year.

Only one choice leaves a way back. The prototype's Claude Platform workspace is encrypted under a customer-managed key (CMEK), a key the company controls in its own key management service, set up through Enterprise Frontier Safeguards (beta) or Enterprise Data Controls. Revoking or disabling that key is reversible: re-enable it, or restore Anthropic's access to it. Until that happens, and once the key has stopped working, Anthropic can't decrypt what the key protects. Deleting the key can't be undone.

Disabling suits a project that may return, with one caution: retention periods keep running while the key is off. The workspace also can't swap in a replacement key, because attachment is permanent.